An IT support technician is sorting tickets from three colleagues whose shell commands were refused. The wording differs on each ticket, and only one includes recovery advice, so he assumes he has three separate faults.

All three are Claude Code's `task output swap refused` message, and the text in parentheses names the check that failed. Reasons include:

- `tasks dir moved or linked`
- `output symlink was re-pointed`
- `output file identity changed`
- `not a regular file`

They report one condition. Claude Code saves each Bash command's output to a file under its temp directory, and something at or along that file's path is no longer what Claude Code created. Only some reasons carry a `To recover:` sentence, so its absence doesn't signal a different problem. He can merge the tickets and have each colleague restart with `CLAUDE_CODE_TMPDIR` set to a fresh directory.